Administrators of a self-hosted Claude Managed Agents server have three powers over a scheduled deployment (an agent run at set times) that someone else created: they can read it, pause it, and archive it. Three other actions belong to the deployment's creator alone: updating it, unpausing it, and running it manually.